Having passed the credential to the client constructor, a developer on a bookstore's catalog-cleanup agent deleted it from the later calls as redundant. A reviewer wants to know where it belongs.

In Anthropic's sample Python webhook handler for Claude Managed Agents (beta) self-hosted workers, the environment key from `ANTHROPIC_ENVIRONMENT_KEY` is used three times: as `auth_token` on the client, and as `environment_key` on both the queue poller and `handle_item()`, the method that processes a claimed work item. The value of `ANTHROPIC_ENVIRONMENT_ID` goes to those same two calls as `environment_id`.

```python
client = anthropic.AsyncAnthropic(auth_token=environment_key)

async for work in client.beta.environments.work.poller(
    environment_id=environment_id,
    environment_key=environment_key,
    block_ms=None,
    reclaim_older_than_ms=2000,
    drain=True,
    auto_stop=False,
):
    await client.beta.environments.work.worker(workdir="/workspace").handle_item(
        work_id=work.id,
        environment_id=environment_id,
        session_id=work.data.id,
        environment_key=environment_key,
        work_secret=work.secret,
    )
```